`files.store.s3.region` is the only cloud file store location setting with a default on a self-hosted Claude Managed Agents server. It takes the value of `AWS_REGION` and is required unless that variable is set. Its companion, `files.store.s3.bucket`, names the bucket for `s3`. For `gcs`, the location of Files API contents is `files.store.gcs.bucket`, and for `azure` it's `files.store.azure.account` with `files.store.azure.container`. All three backends need `store.backend: postgres`.